**Self-test: four Claude Tag scenarios**

Predict each outcome before reading the answer. All four use the Claude Tag API, a beta for Claude Enterprise organizations only. A Bundle is a named set of instructions, repositories, plugins, credentials, and domain entries.

**Scenario 1.** A session draws on two Bundles, one with 140 plugins and one with 90 different plugins. How many does it load?

*Answer:* 200. The session cap counts plugins over all of a session's Bundles together, and loading stops there. A second limit with the same number is independent: a request that adds a plugin to one Bundle may hold at most 200 distinct IDs.

**Scenario 2.** A channel rule applies a Bundle to channels according to their names. Can a script rewrite the Bundle's instructions?

*Answer:* Yes. A rule doesn't block the API, and neither do attachments to channels, group direct messages, workspaces, or Slack defaults. The rule matters for deletion in claude.ai, which only an organization owner can do for such a Bundle.

**Scenario 3.** You list Bundles. Which appears: the on-call Bundle or a channel's own Bundle?

*Answer:* Only the on-call Bundle, which claude.ai attaches in an on-call setup. It's readable, but the API can't alter its contents. Claude Tag manages a channel's own Bundle for itself and leaves it out of the list, and people change it in claude.ai.

**Scenario 4.** An organization isn't enabled to run Claude's sessions in the cloud and has no other restriction. It adds one repository, then separately removes another.

*Answer:* The addition can fail with `403` `remote_sessions_not_enabled`. The removal is allowed.